**Q: I'm scripting around the fraud-detection skill in `anthropics/healthcare`. I believe the output location is printed as the last line of Claude's response, so I can parse it from there. Correct?**

Correct, that is what Anthropic's skill instructs. Claude is told to end its response with the run-directory path on its own line, in this form:

```
Run directory: <absolute $FRAUD_OUT_DIR>
```

`$FRAUD_OUT_DIR` is the directory created for that run, which holds the rendered provider packets, the `index.html` dashboard and `referrals.xlsx`. The path is given as an absolute one. The skill states the purpose of the line: it lets downstream graders and tools locate the artifacts. It follows the relay of ranked referrals and total exposure.